A string like `sk-ant-api03-R2D...igAA` is an abbreviated view of a Claude API key: a leading part, an ellipsis, then a short trailing part. The example response for re-enabling a disabled key presents the key this way. The value sits in the `partial_key_hint` field returned by Enable API Key, the beta organization API endpoint at `POST /v1/organizations/api_keys/{api_key_id}/enable`.